A communications coordinator at a community theatre asks for a redesign of one part of the theatre's website. She wonders who actually makes the change, how she'll know when it is finished, and whether she can look at it afterward.

With the Flint plugin, available in the Claude plugin marketplace for Flint's AI website builder, the edits are carried out by background agents. The plugin runs these agents, and they make changes to Flint-managed sites. It also monitors their progress, so tracking the job is part of what the plugin does. When the edits are complete, it returns preview links.

So the coordinator's sequence is short: she describes the redesign in plain language, the plugin starts the background work and watches it, and she opens the preview link that comes back to see the result. Deploying to production remains available for when she is ready.